**Clicking a URL in Claude Code fullscreen mode does nothing**

*I'm new to this. There's a link in the output, I click it in fullscreen mode, and nothing opens. A tutorial I watched showed a plain click working.*

Hold a modifier key while you click. Claude Code 2.1.181 (June 17, 2026) changed how URLs open in fullscreen mode: it began requiring Cmd+click on macOS, or Ctrl+click otherwise. The change was made to match how native terminals handle links. A tutorial showing a plain click was probably recorded on an earlier version. On a Mac, hold Cmd and click the URL, and on other platforms hold Ctrl.